# Worked Example: Auditing Request Settings Before Adopting Claude Opus 5.6

A team running three workloads on Claude Opus 5.5 reviews each configuration before changing the model to `claude-opus-5-6`.

| Workload | Current setup |
|---|---|
| Nightly reports | Batch requests, `output-300k-2026-03-24` beta header, `max_tokens` above the standard limit |
| Chat assistant | `speed: "fast"`, compaction (beta), low `max_tokens` |
| Ticket tagger | Strict tool use, schema containing `nullable` |

**Nightly reports.** The header raises the batch output limit on Claude Opus 5.5 only. Claude Opus 5.6 ignores it, so the oversized `max_tokens` would return an error. The team brings the value within the standard limit. The job is written in Go, where the field is `MaxTokens`, as in C#. Java and PHP call it `maxTokens`.

**Chat assistant.** Here `max_tokens` moves upward. Compaction summarizes the conversation, and Claude Opus 5.6 produces longer summaries than its predecessor. With too small a limit, the summary can be cut off or absent. The team also checks fast mode availability, because asking for `speed: "fast"` on a Claude Opus 5.6 request where fast mode isn't available results in an error.

**Ticket tagger.** Most keywords outside JSON Schema draw a 400 error from Claude Opus 5.6 under strict tool use or structured outputs. `nullable` is one of them, so the team removes or replaces it even though Claude Opus 5.5 has been accepting the schema.

**Effort, for all three.** The five effort levels are the same on both models, and each defaults to `medium`. A matching level name doesn't imply a matching amount of thinking, so the team starts every workload at `medium` and compares several levels on its own reports, chats and tickets.